Is a doubtful block in a Claude app's prompt doing real work? The question needs only two eval configurations. Prepare a cleaned version of the prompt's opener, run it once without the block and once with the block added, and compare cost and quality between them. The block is the only difference, so the comparison shows whether it is load-bearing. This inexpensive check is a two-cell ablation.